An `event_id` has a bounded life on a Claude Managed Agents stream connection that uses event deltas (beta). The connection emits at most one `event_start`, the event that announces a preview, for that identifier. The buffered event, such as the finished `agent.message`, is the last thing the connection delivers for it. Both statements are guarantees about a single connection, and the manual pattern for reconciling previews relies on them.